The MCP dialogs in the Claude Code VS Code extension, which deal with MCP servers, got three improvements in version 2.1.336. A plain command line pasted into the Command field is split. A claude.ai connector's sign-in says how it ends. In the new look, the extension's newer interface, a server's page shows its scope and address.